For a vineyard's harvest-report agent, a developer generates a permissions cheat sheet with a shortcut: any URL without an ID at the end must need the "list" permission. One row comes out wrong.

On Claude Models on Google Cloud (Anthropic managed), `GET /v1/deployment_runs` returns the list of deployment runs but needs `deployments.get`, not `deployments.list`. That one IAM permission authorizes three routes:

```
GET /v1/deployment_runs
GET /v1/deployment_runs/{deployment_run_id}
GET /v1/deployments/{deployment_id}
```

`deployments.list` covers only `GET /v1/deployments`, the list of deployments themselves. The developer adds an exception to the generator so that reading runs, singly or as a list, maps to `deployments.get`. All three predefined roles include it, so `roles/claude.viewer` is enough for someone who only checks run history.